**I set my learning style to explain-to-me. Will the Law Student Plugin brief cases for me in that mode, at least if I paste in the opinion?**

It still won't brief the case. In Anthropic's claude-for-legal Law Student Plugin, `/law-student:case-brief [case]` behaves the same way in both drill-me and explain-to-me modes: it supplies a template in your preferred format and pushes back on what you wrote. Pasting the case text does add one thing. The skill can then extract the court's own language into the template's slots. The plugin's README draws the distinction this way: "that's pointing at the source, not writing for you."